Full documentation of a UI component can be organized under seven headings: description, variants (each with when to use it), props (property, type, default, description), states, accessibility, do's and don'ts, and a code example suited to the framework. The states covered are default, hover, active, disabled and loading, each with its visual and its behavior. That layout is the output of `/design-system document [component]`, a mode of the design-system skill in Anthropic's Design plugin.